A concert seating app's developer is writing a parser and wants to know what comes back, and what to save, after telling Anthropic about the company's Amazon S3 bucket.

Registering a bucket through the Admin API for customer-owned storage in Enterprise Frontier Safeguards (EFS, in beta) returns an External Storage, Anthropic's record of the bucket:

```json
{
  "type": "external_storage",
  "id": "estrg_01SDCCSbTxrXDpWc1phhtcfK",
  "display_name": "Claude retention",
  "provider_config": {
    "type": "aws",
    "account_id": "111122223333",
    "bucket_name": "acme-claude-retention",
    "region": "us-east-1"
  },
  "status": {
    "type": "pending_configuration"
  },
  "setup_template_version": null,
  "created_at": "2026-10-08T17:00:00Z",
  "updated_at": "2026-10-08T17:00:00Z"
}
```

The parser should read `status` as an object whose `type` is `pending_configuration`, and accept `null` for `setup_template_version`. The value to save is `id`, which begins with `estrg_`, because later setup steps use it.